**I'm new to administering Claude for our company. Where does enterprise search actually live, and do I have to give each employee access one by one?**

Enterprise search, Claude's search across a company's connected tools, comes as a dedicated, shared project personalized with your company's name. As Anthropic described it on October 16, 2025, the project includes custom prompts that help Claude search effectively across the company's tools, along with simple setup steps for connecting essential work apps. You do not need to grant access person by person. Once an admin sets up the project and connects the essential tools, everyone in the organization gets access to it automatically.